**Q: I'm testing Auto mode on Bedrock. The instructions mention a "Server-side Auto mode checks" setting and tell me to check a gateway. I assumed I had to switch that setting on, and we don't have a gateway. What now?**

You don't need the setting. **Server-side Auto mode checks** has no effect in Claude Desktop on 3P with Amazon Bedrock, so skip any instruction about it in the "Test Auto mode checks on one device" procedure. That procedure confirms that your provider reviews Claude's Auto mode actions before Claude Code's built-in safety check ends on February 16, 2027.

Where the procedure's results table tells you to check a gateway, check the proxy that you set with a base URL key, if you use one.